**Onboarding note: the two identities our Linked billing back end uses**

Welcome to the team. Our app uses Linked billing, where customers connect their own Claude organization to a user profile in ours so that their requests can bill them. It is part of Claude Platform OAuth, a Beta Service, so endpoints, parameters, and behavior can change.

You will handle two separate credentials, and each has its own jobs.

The first is our app's operator service account. It gets access tokens through Workload Identity Federation, from a federation rule that grants `workspace:developer` (the default). This identity runs the status check, `GET /v1/user_profiles/{id}`, and the unlink endpoint, `POST /v1/user_profiles/{id}/unlink`.

The second is an Admin API credential, meaning an Admin API key or an OAuth access token with the `org:admin` scope. The Usage and Cost Analytics API takes this one. Keep the operator service account away from that API, since its rule grants `workspace:developer` and not `org:admin`. Please don't widen the rule to make it work, because `org:admin` covers the whole Admin API.

Two refusals on the status check and the unlink endpoint concern identity:

- **`401`:** we sent no credential, we sent an invalid one, or its federation rule doesn't grant `workspace:developer`.
- **`403`:** the caller isn't the operator service account of the app whose client ID is in `oauth_app_id`. The right account is refused too when its token is limited to one session.

When you see `401`, inspect the token and the scope of its rule. When you see `403`, compare the calling account with the client ID in `oauth_app_id`, then check whether the token is limited to one session.